`description`, `directory_url` and `name` describe the listing in a Connector Request Block's `directory_connector`, in the beta Connectors API for Claude Enterprise organizations. `description` is the one-line description and `directory_url` is the listing's page in the connector directory on claude.ai. Each is null when the listing has none, or once it is delisted. `name` is the display name members see, and after delisting it holds the name the directory last gave the connector, or null.